**Design review: the document list for a file picker**

*Proposal under review:* our Model Context Protocol (MCP) server will expose the list of available documents as a tool, and the chat app's file picker will display that list.

*Reviewer's comments:*

I recommend changing this to a resource. The picker is part of the interface, so our code needs to decide when the list is loaded. A tool leaves the timing of the call to Claude. MCP resources are app-controlled: application code chooses when to fetch the data and how to use it, usually to fill part of the UI or to add context to a conversation. The guideline is to reach for resources whenever data has to get into the app or its UI, and that describes this feature.

Fetching documents for a file picker is one of the common uses of resources. Two others are populating autocomplete options and adding context to messages before they go to Claude. If we later suggest document names in the input box, the same reasoning will apply.

A good model for the flow is "Add from Google Drive" in Claude's web interface, which demonstrates app-controlled behavior in three steps:

1. The application fetches a list of available documents.
2. It displays them in the UI.
3. It injects the content of the selected document into the chat context.

Our app can follow that sequence with resources. It fetches the list, renders the picker, and adds the chosen document's content to the message before sending it to Claude.

*Outcome:* the document list and document contents will be exposed as resources.